**The `Code` element in the VS Code extension**

`Code` is an element that a Claude Code mod, a plugin with a hooks module, can include in the tree its `ui.render` hook returns. The VS Code extension ignores five of its props: `language`, `path`, `startLine`, `format`, and `wrap`. Code therefore draws there without colors or line numbers. A block with this prop shows the diff's raw text in VS Code:

```js
format: 'diff'
```